**Q: I just found the Zoom plugin for Claude. Does it suggest a naming convention for environment variables in a Rivet project, or do I make up my own?**

It gives you one. The partner-built Zoom plugin, which lives in the anthropics/knowledge-work-plugins GitHub repository, has a Rivet SDK skill, and that skill includes a reference of standardized `.env` keys for Rivet-based Zoom integrations. Every key begins with the prefix `RIVET_`.

The keys fall into two groups. Core keys cover credentials and OAuth settings, such as `RIVET_CLIENT_ID`, `RIVET_WEBHOOK_SECRET_TOKEN` and `RIVET_REDIRECT_URI`. Port keys set the ports that modules use, such as `RIVET_PORT` and `RIVET_CHATBOT_PORT`. These lines from the reference's example show both groups:

```env
RIVET_CLIENT_ID="..."
RIVET_CLIENT_SECRET="..."
RIVET_CHATBOT_PORT=4001
RIVET_TEAMCHAT_PORT=4002
```